**Q: Research Desk workshop, TODOs 1 and 7: which file?**

Both are in `src/lib/orchestrator.ts`. The Research Desk workshop in Anthropic's anthropics/cwc-workshops repository leaves numbered `TODO(workshop-N)` stubs for participants to fill in, and its `research-desk/solutions` folder has the finished copy of this file at the same path. The file contains two things: the `user.message` send and the dispatch handler. For context, you chat with an agent called the head of research, and sending a message is one half of that chat round-trip. The head of research dispatches one filing analyst per ticker through a custom tool, which the app's own server fulfils.